**I close out my log record when `content_block_stop` arrives, and sometimes more output follows. Which Claude streaming events bracket the whole response?**

The pair you want is `message_start` and `message_stop`. In a Claude Messages API stream, `message_start` is sent a single time at the beginning and contains the message metadata. `message_stop` is sent a single time at the end and marks the message as complete. By contrast, `content_block_stop` only says that one block finished, so another block, such as a tool call after some text, can still follow.

With the TypeScript SDK and a `stream` from `client.messages.stream()`:

```typescript
for await (const event of stream) {
  switch (event.type) {
    case "message_start":
      console.log("response began");
      break;
    case "message_stop":
      console.log("response complete");
      break;
  }
}
```

The `stop_reason` and usage figures arrive in the `message_delta` event.